When Office closes or freezes while Claude for M365 is running, Windows, Office, and Claude each hold evidence, and an admin reads it in sequence. What the user reports comes first, together with the downloaded transcript. Three Windows tools follow: Reliability Monitor, then Event Viewer, then the Windows Error Reporting files. After those comes the Office Telemetry Log, and the last stop is the OpenTelemetry collector. On a platform other than Windows, the Windows and Office records are absent, since they exist only on Windows.